An architect at a logistics startup has seven microservices on an older Spring Boot release. He wants to see what a list of breakages looks like, and whether a tool would respect the order his team signed off.

The Spring PetClinic trial of the code-modernization plugin for Claude Code (7 services, Spring Boot 2.6 to 3.3) shows both. Its delta catalog, the list of what the newer version breaks that the code actually uses, named 59 `javax` imports in 10 files to move, a request that answered 200 on 2.6 and 400 on 3.3 (verified by running both), a Hibernate 6 identifier check that came out safe, and a monitoring endpoint that Boot 3 dropped. The pilot then stopped at the plan gate: the approved plan named a different first service, and the command enforced the plan.